Claude in Claude.ai can generate project status reports by querying several connected data sources at once. It pulls updates from emails, Slack channels, meeting notes and project tools, extracts the information from their different formats, and consolidates it into one tracker. That tracker shows who is working on what, what is blocked and where things stand. The tools involved need to be connected to Claude so that it can query them directly.